Every option in the login component of an escape-room booking system has been tried, and the vendor confirms it: the component can't verify ES256. Players who choose their Claude account can't finish logging in.

This is the case for changing the signature itself. Sign in with Claude (beta) can sign an app's ID tokens with RS256 in place of ES256. The person making the change needs the Admin role in the Claude Console organization, so a developer without that role has to ask someone who has it. The admin then does the following:

1. Opens the app from the OAuth apps page, https://platform.claude.com/customers/oauth-apps.
2. On the **Settings** tab, sets **ID token signing algorithm** to **RS256**.
3. Clicks **Save changes**.

The switch takes effect within 2 minutes. Until then a token might use either algorithm, and an RS256-only component might reject a sign-in.